A freelance developer named Ingrid keeps her trace collector's address in a notes file as a raw IP address, with port 4318 and a token tacked on after a question mark. She wants to paste it into a request so that Claude spans reach the collector.

That address breaks several rules of the `endpoint_url` parameter for telemetry destinations, which are created through the Claude API's beta endpoint `POST /v1/organizations/telemetry_destinations`. The value is the base URL of the collector's OTLP/HTTP endpoint, for example `https://gateway.example.com`. It must use `https` and a hostname, not an IP address. If a port is given, it must be 443. The URL can't contain a query string, a fragment, or a username and password, and it can be at most 2,048 characters long.

Ingrid needs an `https` hostname in front of the collector. The `headers` parameter is the typical place for the collector's authentication header.